Canopy's build plan, a file in Anthropic's archived `riv2025-long-horizon-coding-agent-demo` repository, names the libraries that the coding agent should use for the sample project management app. `@dnd-kit/core` v6.3.1 together with `@dnd-kit/sortable` provides drag-and-drop Kanban boards. Recharts v3.5 draws the dashboard's burndown, velocity and pie charts. The plan assigns date handling and formatting to date-fns v4, icons to Lucide React, unique identifiers to uuid v11, and rich text descriptions to React Markdown.